Support in the beta MCP connector extends past Opus and Sonnet to three more model families. For Haiku, the Messages API can connect to remote Model Context Protocol servers with `claude-haiku-5-5` and `claude-haiku-4-5-20251001`. For Fable, the models are `claude-fable-5-2`, `claude-fable-5-1` and `claude-fable-5`. For Mythos, they are `claude-mythos-5-2`, `claude-mythos-5-1`, `claude-mythos-5` and `claude-mythos-preview`.